**Flattening a tool loop for batch: what does that mean, and is it safe?**

A Claude tool-use loop normally goes back and forth: the model requests a tool, your code runs it, and the result returns in the next turn. Flattening removes those round trips. Your code pre-fetches the inputs that the tools would have returned and puts them into a single request, which can then go to the Batch API.

It isn't always safe. Avoid flattening when it changes how the model reasons. A job that always looks up the same customer record is easy to pre-fetch, while a job in which each lookup depends on the previous result may be reasoned through differently once it is flattened. Compare pass rate and cost per task on your eval. Batching also assumes that no user is waiting for the response.